**What `OTEL_LOG_RAW_API_BODIES` reveals in the Claude Agent SDK**

`OTEL_LOG_RAW_API_BODIES` exports Anthropic Messages API request and response JSON as OpenTelemetry log events from a Claude Agent SDK agent. Those bodies can include the entire conversation history, although extended-thinking content is redacted. Enabling the variable implies consent to everything that `OTEL_LOG_USER_PROMPTS`, `OTEL_LOG_TOOL_DETAILS`, and `OTEL_LOG_TOOL_CONTENT` would reveal. It should remain unset unless the observability pipeline is approved to store the data the agent handles.